**Does every call in the integration opt in to the beta?**

Not every request in an integration that charges a customer's Claude organization has to opt in to a beta. Although Linked billing as a whole is in beta on the Claude API, the header requirement is narrow: it covers only the requests that include `billing_policy`. For those, the value to send as the beta header is `user-profiles-billing-2026-10-01`. Calls that leave `billing_policy` out can omit this header.